The audit scope `read:org_audit` lets a key call any read endpoint of the Claude Compliance API. For the Activity Feed (`GET /v1/compliance/activities`) it is accepted instead of `read:compliance_activities`. For the organization-data endpoints, which cover organizations, roles, groups, effective settings and Security posture, it is accepted instead of `read:compliance_org_data`. The scope is read-only, so its coverage is limited to reads; a delete endpoint names its own required scope after `Needed:` in a 403 message.